After exporting gateway variables for Amazon Bedrock, such as `ANTHROPIC_BEDROCK_BASE_URL`, you can check that Claude Code picked them up. The evidence is a group of rows naming the provider, the gateway address and skipped authentication, for example `API provider: Amazon Bedrock`, `Bedrock base URL: https://llm-gateway.example.com/bedrock` and `AWS auth skipped`. If no base URL row appears, the session didn't receive that variable. These rows appear on the **Status** tab that the `/status` command opens, and the check calls for starting `claude` from the shell that holds the variables.